`read:compliance_activities`, `read:compliance_user_data`, `read:compliance_org_data`, and `read:rbac_groups` are the scopes to select on a key under Centralized Management when it replaces a key that held `read:org_audit`. A key under Centralized Management works across all organizations beneath a parent organization and is created on admin.claude.com. These four scopes leave a gap: to read members, invites, or custom roles, you additionally create a key with `read:members` in each organization.